**When coverage text in the prompt is not enough**

A prompt filled with policy descriptions lets a chatbot explain collision or liability coverage, yet it cannot price a particular car for a particular driver. That job needs something computed or looked up at the moment the customer asks. On the Claude API, the feature for this is client-side tool use. The developer describes a tool, and the model (`claude-opus-5-6` in Anthropic's insurance example) selects it and supplies argument values. Describing a tool does not make it run, so the application must carry out the actual quote calculation itself.